**Does an MCP server have to honor `tasks/delete`?**

*I assumed that sending `tasks/delete` guarantees the task is gone. A colleague says servers can refuse. Who's right?*

Your colleague. In SEP-1686 (MCP Tasks proposal, created 2025-10-20), deletion is at the discretion of the receiver, the side that runs the task. It MAY accept or reject a delete request for any task. It MAY also skip deletion support entirely, or allow it only for certain statuses, for example only terminal ones such as `completed` or `failed`. When a receiver does accept the request, it SHOULD remove the task along with all associated results and metadata. These rules describe the experimental tasks feature of the `2025-11-25` Model Context Protocol specification; the draft specification relocates tasks to the `io.modelcontextprotocol/tasks` extension (SEP-2663).